The Anry plugin, which connects Claude to a user's website and ads, is listed in the Claude marketplace with the developer tier "Verified." Its maker is Flowganise Pty Ltd. The marketplace explains the tier this way: "Verified plugins come from developers whose identity Anthropic has verified." For Anry, the label therefore means that Anthropic has verified its developer's identity.